The team behind an invoice-matching agent receives a new server archive whose version differs from theirs only in the last number. Their runbook says every update means a database backup, a list of configuration changes and an overnight outage notice to the finance staff.

In self-hosted Claude Managed Agents, a release where only the third version number changes is a patch release. A patch release has no migration, which is the irreversible database schema change that comes with a larger upgrade such as moving from 0.18.0 to 0.20.0. With no migration, the team can skip the backup. It can also skip the upgrade guide's "From" sections, the lists of changes tied to each earlier release.

If the invoice agent is deployed on Kubernetes, the servers can stay running during the patch upgrade too. That allowance is specific to Kubernetes.